Seven tools make up one Claude marketplace plugin for discovering and verifying products in a KYB-attested merchant network. Three names begin with `find`: `find_inventory`, `find_merchant` and `find_affiliate_programs`. Another three begin with `get`: `get_feed`, `get_brand_attestation_status` and `get_trust_fabric_stats`. The remaining one is `verify_brand_attestation`. All seven belong to droplinked, a plugin that its marketplace listing describes as read-only.